When a request through a Claude Enterprise MCP tunnel fails, ask three questions in sequence. Is the tunnel client connected to Anthropic? Did Anthropic and the proxy complete their TLS handshake? Did the proxy route the request to your MCP server? Logs that hold no trace of the request call for the organization, certificate, and route checks, found in the troubleshooting case "Adding the connector fails, or no tools appear".